**I usually give my Claude tools a description of three or four words, since the function name says it all. Does that field really matter?**

It matters a great deal. The `description` field of a tool specification is crucial for helping Claude understand the tool, so a few words fall short of the recommended practice. A good description covers three things: what the tool does, when Claude should use it, and what it returns. Aim for 3-4 sentences. The same care applies one level down, inside `input_schema` (the JSON schema that lists the function's arguments), where each argument should get a detailed description of its own.